To see what an agent did wrong in a flagged session of self-hosted Claude Managed Agents, you read excerpts from the transcript next to a risk type such as **Followed a prompt injection**. Usually a recommended fix comes with them, linked to the page where it's made. You might be sent to the agent to change a tool's permission or turn off unneeded tools, to a memory store to remove or edit a memory, or to a vault to store or replace a secret. Risk detection calls this record of a single risky act a finding.